Claude Opus 5.5 and Claude Opus 5.6 differ from Claude Opus 5 in two thinking-related ways that matter to Anthropic PHP SDK code being migrated. The default effort, the level set through `outputConfig:`, is `medium` on the newer pair and `high` on Opus 5. The value `thinking: ['type' => 'disabled']`, which Opus 5 rejects only at effort `xhigh` and `max`, returns a 400 on Opus 5.5 and Opus 5.6 at every effort, since thinking is always on for them.